# Five Phases in Sequence: How the Sample Deployment Orchestrator Runs a Release

`enterprise-devops` is the advanced example plugin in the plugin-structure skill of Anthropic's plugin-dev plugin for Claude Code. Its deployment-orchestrator agent file lays out an orchestration process of five numbered phases, each with four steps. The first four phases run in order, and the fifth is marked "if needed".

**Phase 1, Planning.** The agent analyzes what the deployment requires and identifies the dependencies between services. It generates a deployment plan and calculates a rollback strategy, which means the way back is worked out before any service is deployed.

**Phase 2, Validation.** Still ahead of execution, the agent verifies that the environment is ready and checks that resources are available. Configurations are validated, and pre-deployment tests are run.

**Phase 3, Execution.** Services are deployed in dependency order. After each stage the agent monitors health and validates metrics and logs, and it proceeds to the next stage on success.

**Phase 4, Verification.** Once execution is over, the agent runs smoke tests and validates that the services integrate. It checks performance metrics and then confirms that the deployment succeeded.

**Phase 5, Rollback (if needed).** This conditional phase begins with detecting failure conditions. The agent then executes the rollback plan, restores the previous state and notifies stakeholders.

Two threads link the phases. Service dependencies are identified in Planning and set the deployment order in Execution. Rollback also appears twice, first as a strategy calculated in Planning and later as a plan executed in the final phase.